A pending indicator that never clears in a Claude Managed Agents client can come from expecting every sent event to arrive first with `processed_at` set to `null`. Some events are processed the moment they are received, so their first echo already has a timestamp and should be marked acknowledged right away. The types that bypass the queue this way are `user.tool_result`, `user.custom_tool_result` and `user.define_outcome`.